An operator runs untrusted code for two different users and plans one workspace for each, both inside the same Google Cloud project. For self-hosted Claude Managed Agents (beta) on Claude Models on Google Cloud (Anthropic managed), that layout fails to isolate them: the worker's IAM role covers both workspaces, along with any others in the project. What the operator needs is a separate Google Cloud project for each untrusted workload.